Homebrewers using a brewing-club app ask questions of the club's collected handbooks, and they keep replying to answers with "says who?" The developer has no way to show which lines of which handbook an answer came from, and can't check the answers either.

Citations, a feature of the Claude API, fits this problem. It grounds Claude's responses in source documents that the developer provides, and it returns the exact passages that support each claim. The developer sends each handbook as a `document` block in a Messages API request, sets `citations.enabled=true` on every one of those blocks, and asks the question with a model such as `claude-opus-5-6`. The response pairs claims with citations that point to locations in the handbooks. The app can print those passages under the answer for club members, and the developer can read them to verify that the answer matches the text.